# Reference card: the three thinking configurations in the Anthropic Go SDK

Requests to the Claude API built with `anthropic.MessageNewParams` have a `Thinking` field. Setting it enables Claude's internal reasoning, and the reply then holds `ThinkingBlock` content ahead of the final `TextBlock`. The field can be filled in three ways.

## Adaptive: Claude decides when and how much to think

Go developers often look for a `ThinkingConfigParamOfAdaptive` function, but the SDK has none. Declare the variant, then point the union at it:

```go
adaptive := anthropic.ThinkingConfigAdaptiveParam{Display: anthropic.ThinkingConfigAdaptiveDisplaySummarized}
// inside anthropic.MessageNewParams:
Thinking: anthropic.ThinkingConfigParamUnion{OfAdaptive: &adaptive},
```

## Enabled: a fixed token budget

`anthropic.ThinkingConfigParamOfEnabled(N)` is the form for older models, those before 4.6. The budget `N` has two limits: its minimum is 1024, and it must be smaller than `MaxTokens`. With `MaxTokens: 16000`, a budget of 4000 passes both tests, while 512 and 16000 each fail one.

| Models | Status of the budget helper |
|---|---|
| Before 4.6 | The way to enable thinking |
| Opus 4.6, Sonnet 4.6 | Deprecated; use adaptive |
| Fable / Mythos 5/5.1/5.2, Opus 4.7+, Sonnet 5+ | Removed, 400 error if sent; use adaptive |

## Disabled: no thinking

```go
Thinking: anthropic.ThinkingConfigParamUnion{OfDisabled: &anthropic.ThinkingConfigDisabledParam{}},
```

Whether this is accepted depends on the model and on effort, the setting that trades cost for quality. On Claude Opus 5 it is valid up to effort `high`; combined with `xhigh` or `max` it yields a 400. Claude Opus 5.6, Claude Sonnet 5.6 and Claude Opus 5.5 reject it with a 400 at all effort levels, and lowering `Effort` is the alternative on them.